Registry entries for Agent Skills carry five fields, and an enterprise keeps one entry for every Skill it deploys on Claude Platform. Purpose states the workflow the Skill supports. Owner names the team or individual responsible for maintenance. Version records what is currently deployed. Dependencies lists the MCP servers, packages or external services the Skill requires. Evaluation status gives the date and results of the last evaluation. The registry is internal to the organization, and it goes together with naming conventions that are applied consistently across the whole organization.